Priya builds a tool that lets travel agents ask Claude to read hotel and airline pages. When a page fails to load, her agents see a generic failure, and she wants to show them a more specific reason.

The Claude Messages API names web fetch failures with `WebFetchToolResultErrorCode`, a string type with ten possible values. Three of them are `"invalid_tool_input"`, `"url_too_long"` and `"url_not_allowed"`. Priya can match on the code and give each one its own message in her interface, starting with those three. Because the type has ten values in all, handling only these three leaves seven others uncovered, so her code also needs a default branch for any `WebFetchToolResultErrorCode` value that she has not written a specific message for.